**Test plan for a Claude Managed Agents stream consumer**

These cases feed scripted event sequences into a client loop that reads a Claude Managed Agents session stream. Each `session.status_idle` event carries a `stop_reason`, and the loop's behavior must follow `stop_reason.type`, which has four values.

**Case 1: confirmation pending.** Emit an `agent.tool_use` with `evaluated_permission` equal to `'ask'`, followed by an idle with `requires_action`. *Expect:* the client sends `user.tool_confirmation` and keeps reading, because the next move belongs to it.

**Case 2: custom tool pending.** Emit `agent.custom_tool_use`, then a `requires_action` idle. *Expect:* a `user.custom_tool_result` is sent and the loop stays open. Cases 1 and 2 catch any implementation that exits on every idle event. Sessions also idle transiently between parallel tool executions, so an idle never shows by itself that work is finished.

**Case 3: finished or failed.** Emit an idle with `end_turn`, and in a second run one with `retries_exhausted`. *Expect:* the loop exits both times.

**Case 4: spend cap.** Emit `session.usage`, directly followed by an idle with `budget_reached`. *Expect:* the final cost from the usage event is recorded before the exit, since that is the order in which the platform sends them. The loop exits unless the client is built to change or remove the session's budget.

**Case 5: self-hosted, nothing to answer.** For a session on a self-hosted sandbox, emit a `requires_action` idle with no pending call. *Expect:* the client reports a failed worker. A test that hangs here has exposed the endless wait that occurs when the worker fails its claimed work item and the loop continues unconditionally.